A product manager at a small consultancy must pitch ideas for automated assistants and wants realistic examples to start from.

Anthropic's September 29, 2025 article names four agent types that developers can build with the Claude Agent SDK. Finance agents help evaluate investments by accessing external APIs, storing data and running code for calculations. Personal assistant agents book travel, manage calendars, schedule appointments and put together briefs by connecting to internal data sources and tracking context across applications. Customer support agents handle high-ambiguity requests, like customer service tickets, by reviewing user data, connecting to external APIs, messaging users back and escalating to humans when needed. Deep research agents search file systems, synthesize information from multiple sources, cross-reference data across files and generate detailed reports. Anthropic presents these four as examples and says developers can build much more.